Don't start building an Amazon S3 bucket for customer-owned storage until you have confirmed that your organization can use Enterprise Frontier Safeguards, since access to that beta is a prerequisite. The sign to look for is the program appearing with a **Configure** button in the Claude Console. You will find it, if your organization has access, on the Programs page, which is served at https://platform.claude.com/settings/programs.